**`telemetry.resource_attributes` labels on metric data points**

The labels in the Claude apps gateway's `telemetry.resource_attributes` setting are OpenTelemetry resource attributes, and Claude Code also duplicates each one onto every metric data point it exports. A label such as `deployment.environment.name: prod` can therefore be used to filter metrics even in a backend that doesn't index resource attributes. Claude Code's metrics cardinality control is where this copying can be turned off.